**Two different skills, one label, no session**

An agent carries a skill called "report", and one of its subagents carries a different skill that is also called "report". That setup could start sessions on self-hosted Claude Managed Agents 0.18.0, but session creation is refused on 0.20.0. The check spans the agent together with its subagents, so compare skills at both levels. Drop one skill, or change the value of its `name` so the two no longer match.